**`managed-agents-2026-04-01`: the beta value for vaults and credentials**

`managed-agents-2026-04-01` is the `anthropic-beta` value for vault and credential calls in Claude Managed Agents, where vaults store Anthropic-managed secrets and credentials are the secrets inside. The Python and TypeScript SDKs add it automatically for `client.beta.vaults.*`. Raw HTTP requests have to include it themselves, together with `anthropic-version` (for example `2026-10-21`) and an API key. The key goes in `x-api-key` or in `Authorization: Bearer <key>`.

```
GET /v1/vaults
anthropic-beta: managed-agents-2026-04-01
anthropic-version: 2026-10-21
x-api-key: <key>
```